# How to start with the Zoom REST API using the `build-zoom-rest-api-app` skill

Anthropic's knowledge-work-plugins repository on GitHub includes a partner-built Zoom plugin for Claude, and that plugin's reference skill for the Zoom REST API is `build-zoom-rest-api-app`. For developers new to the API, the skill sets out a Quick Start Path of seven steps, to be followed in order.

1. **Run preflight checks first**, using `RUNBOOK.md`.
2. **Understand the API design.** Read `concepts/api-architecture.md` before setting up authentication. It explains base URLs, regional endpoints, the rules for the `me` keyword, the difference between a Meeting ID and a UUID, double-encoding, and time formats.
3. **Set up authentication** with `concepts/authentication-flows.md`. The skill matches the OAuth flow to the kind of app: Server-to-Server OAuth serves backend automation, while User OAuth with PKCE serves user-facing apps.
4. **Create a first meeting.** The file `examples/meeting-lifecycle.md` follows a meeting through Create → Update → Start → End → Delete. It has full CRUD (create, read, update, delete) examples in both curl and Node.js, and it shows webhook event integration.
5. **Handle rate limits** with `concepts/rate-limiting-strategy.md`.
6. **Set up webhooks** with `examples/webhook-server.md`.
7. **Troubleshoot issues** with `troubleshooting/common-issues.md`.

In this order, two preparatory steps come ahead of authentication, and the first meeting is created only at step four. A developer who follows the path has therefore met Meeting IDs, UUIDs and time formats, and has chosen an OAuth flow, before working through the meeting examples.